**Worked example: matching questions to Ableton Knowledge tools**

Suppose a musician who uses Ableton Live and Push adds Ableton Knowledge, Ableton's experimental plugin in the Claude marketplace, and brings Claude a few questions. Going by the tool names, each question has a natural match.

*"How does this Push feature work?"* Four tools are named for product manuals: `search_live_manual`, `search_push_manual`, `search_move_manual` and `search_note_manual`. The Push one fits here.

*"What changed in a recent Live release?"* The matching name is `search_release_notes`. Searching official release notes for any product is one of the additions that the plugin's listing credits to version 0.8.1.

*"Is there an article about my problem?"* That points to `search_knowledge_base`. According to the listing, v0.8.1 made knowledge base results more accurate and gave them clearer article titles.

*"Does a tutorial video cover this?"* Two tools relate to video, `search_videos` and `search_transcripts`. Better video tutorial search is also on the v0.8.1 list, as are better answers.

One further tool, `get_ableton_knowledge_info`, completes the set of nine.

All of these searches, the listing says, run locally on the musician's own machine, and the plugin makes no network requests or API calls other than those Claude itself makes. Because the plugin is a prototype and not an official Ableton product, and its results may be incomplete, outdated or incorrect, the musician should check any important answer against official documentation.